**Our threat model was written at design time and nobody has touched it since. How do we keep one current?**

Michael Moore, Anthropic's Cybersecurity Lead, addresses this in "Seven security projects for defenders to start now" (December 18, 2026). He recommends keeping a threat model in each repository and updating it in the same pull request as any change that affects it. An agent can compare each change against the model, flag a new entry point, data flow, dependency, or trust boundary that the model doesn't cover, and draft the update for the author to approve. A current model also gives the reviewing agent context to tell which findings matter. For teams with no threat model yet, the Claude Security plugin (beta) can read the code and draft a version for review.